**Why Remote Control should start from a project directory, not home**

You run `claude` in your home directory, accept the trust prompt, and `claude rc` still reports `Workspace not trusted`. This happens because Claude Code's workspace trust dialog, as a security measure, doesn't save trust for the home directory at all. The working approach is to change into a project directory, run `claude` there once to accept the dialog, and then start Remote Control server mode from that directory with `claude rc` or its full form, `claude remote-control`.